**At what point does Anthropic's Verification Portal start remembering my progress on a cloud account link?**

Saving begins when you click **I've granted access**, the button you use once the setup in your cloud has finished. From then on, the portal keeps the linking attempt.

The saved attempt lives only in the browser where you clicked. A different browser, or a coworker's computer, won't have it. Plan to complete the remaining steps from that same browser: answering what the account is used for, if the portal asks about an AWS account or Google Cloud project, and clicking **Verify**.